**Claude created a file while running code. Where is it?**

*Beginner here, using the Anthropic Go SDK with the code execution tool (`CodeExecutionTool20260521Param`). Claude says it saved a file, but stdout doesn't contain it. How do I locate it?*

Look in the `BashCodeExecutionToolResultBlock` in the response. Files that Claude wrote are listed in `b.Content.Content`, and each entry carries one `FileID`. Check `b.Content.Type` first, since `b.Content` is a union that may hold an error.

```go
var fileIDs []string
for _, block := range response.Content {
    switch b := block.AsAny().(type) {
    case anthropic.BashCodeExecutionToolResultBlock:
        if b.Content.Type == "bash_code_execution_result" {
            for _, output := range b.Content.Content {
                fileIDs = append(fileIDs, output.FileID)
            }
        }
    }
}
```

Fetch each file with `client.Files.Download(ctx, id, anthropic.FileDownloadParams{})`, which returns an `*http.Response` whose `Body` you copy and close.